To find which workspace an API key belongs to through the Admin API on Claude API version `2026-10-21`, a developer can no longer read `workspace_id`, since it is not returned. The workspace ID, even when it is the default workspace, now appears in `scope.workspace_id`. Organization-scoped keys are the exception, as they do not carry that field.